**Q: How do I switch on WebRTC in Zoom's Video SDK for Web, and what does it get me?**

Add `webrtc: true` to the options object you pass to `client.init`:

```javascript
await client.init('en-US', 'Global', {
  patchJsMedia: true,
  webrtc: true
});
```

According to the Video SDK for Web reference in the Zoom plugin, a partner-built Claude plugin in anthropics/knowledge-work-plugins, WebRTC mode provides direct peer-to-peer streaming with HD support. The benefits it lists are video up to 1080p HD and improved performance for direct streaming.